**I assumed a company as far along with agents as Canto would be settled on self-hosting them. Is that right?**

No. Canto, a digital asset management software company that runs its own agents on Claude, was still looking for alternatives when its CEO, Wain Kellum, spoke with Anthropic for a "Voice of the CEO" interview. Kellum listed hosting among the things the company was still figuring out. Specifically, he said Canto wanted better ways to host and operate mission-critical agents than running them on its own cloud infrastructure and managing them itself. He raised the point alongside the company's unresolved questions about governance, guardrails, and security.